**Is one `before_id` request enough to be caught up?**

*I assumed the first page from the Compliance API Activity Feed holds the newest events, so with `has_more: true` I'm only missing older stuff. Right?*

It is the reverse. When you call `GET /v1/compliance/activities` on the Claude Compliance API with `before_id`, the page you get sits right next to the cursor you passed. The catch-up loop moves forward toward the present one page at a time.

A response with `has_more: true` therefore means you are still behind. The pages you haven't fetched are the newer ones, lying between that response's `first_id` and now, and they stay unread until you finish the loop or run it again. Keep passing each `first_id` as the next `before_id`, and persist the cursor only once `has_more` is `false`.